Pairing on a call, two engineers at a hotel-housekeeping app try to confirm from a terminal that their Access Transparency log has only grown since they saved a signed snapshot covering 1180 entries. Neither remembers which header carries the credential.

The request they want is a consistency proof from the transparency log, a beta part of the Compliance API. The snapshot is a checkpoint, and its tree size goes in `from`. The Compliance API key goes in `x-api-key`:

```bash
curl --fail-with-body -sS -G \
  "https://api.anthropic.com/v1/compliance/transparency_log/consistency" \
  --data-urlencode "from=1180" \
  -H "x-api-key: $ANTHROPIC_COMPLIANCE_ACCESS_KEY" \
  -H "anthropic-version: 2026-10-21"
```

The key is the one they use for the Activity Feed, with the same scope. The reply holds the proof hashes and the latest signed checkpoint that the proof extends to.